Reference targeting in Claude's browser use tool (`browser_toolset_20260801`) means acting on an element tag from `read_page` or `find`, such as `ref_2`, rather than on pixel coordinates. It is the preferred style wherever the page has a usable accessibility tree. A reference survives the layout shifts and reflows that make coordinates fragile, and it reaches controls that are hard to click with a pointer. On supported models such as `claude-opus-5-5`, Claude switches between both styles according to what the page exposes. Your prompt and the results your application returns steer that choice.